**We track quite a few EVM wallets in TRES. Does the DeBank validation skill do anything about rate limits?**

It paces its calls. The `tres-asset-balance-validation` skill, which ships in the TRES Finance plugin for Claude Code and checks TRES wallet balances against DeBank, tells Claude to add a 0.3-second delay between wallet requests to DeBank. The purpose is to avoid 429 errors, the response that signals a rate limit has been hit. The pause applies while the skill works through your EVM wallets with bash, fetching `all_token_list` for token balances and `all_complex_protocol_list` for DeFi positions for each one.